A social worker who has just finished a home visit can upload the recording straight away, even from the car, and find a draft waiting on arrival at the office. Handwritten notes can be uploaded as well, and the result is AI-drafted documentation for the worker to review. Anthropic's customer case study describes this Claude-powered feature, which is called Binti Form and Case Note Completion and is offered by Binti.